**Claude Tag's timeout and cut-short messages**

"The API request timed out and I stopped after retrying. Mention me to continue." and "An API server error cut my last response short, so it may be incomplete. Mention me to continue." are two messages that Claude Tag posts in Slack. Both always take this form: they ask for a mention and never promise an automatic retry. The user continues by mentioning `@Claude` in the same thread.